**Field names for spotting a paused result in PHP and C#**

*We have a PHP worker and a C# worker reading Claude Message Batch results. With Resumable Messages enabled, which fields mark a paused request in each?*

A paused request comes back as a `succeeded` result. Under Resumable Messages (beta, header `resumption-2026-10-08`), inspect that result's message: if `stop_details` contains `resumption` and its `type` is `available`, the request paused, and `token` holds the resumption token for continuing the turn.

| API field | Java, PHP | C#, Go |
| --- | --- | --- |
| `stop_details` | `stopDetails` | `StopDetails` |
| `resumption` | `resumption` | `Resumption` |
| `token` | `token` | `Token` |

Both workers should run this check on every `succeeded` result once the batch ends.